**What counts as a webhook failure**

A webhook failure is what Inference hooks (Claude Enterprise only) record when the AI security server, the organization's HTTPS verdict service, returns anything besides HTTP 200 with a parseable verdict. Examples include a non-200 status, a body that can't be parsed, and an `action` whose value is neither `"allow"` nor `"deny"`. A failure is not a deny, so error statuses must never be used to block a request. When one occurs, the organization's failure handling setting determines the outcome instead of a verdict.